**Getting the caller's input values in a Kotlin MCP tool**

When a tool on a Kotlin Model Context Protocol (MCP) server runs, it first needs the values it was called with, and any of them may come back as null. Numbers such as coordinates are extracted with `doubleOrNull` and text such as a state code with `content`, in both cases after `jsonPrimitive`. A null check follows the extraction. The values are looked up by parameter name in `request.arguments`, which the MCP Kotlin SDK 0.16.0 makes available in the `server.addTool` handler lambda.

```kotlin
val latitude = request.arguments?.get("latitude")?.jsonPrimitive?.doubleOrNull
val longitude = request.arguments?.get("longitude")?.jsonPrimitive?.doubleOrNull
if (latitude == null || longitude == null) {
    return@addTool CallToolResult(
        content = listOf(TextContent("The 'latitude' and 'longitude' parameters are required.")),
        isError = true,
    )
}
```